An instructor who wants assignments that build students' AI Fluency without an unmanageable grading load can make them authentic and iterative. To evaluate the competencies of the 4D AI Fluency Framework, the same instructor can apply strategies based on outcomes, on process, and on reflection. Both skills, assignment design and assessment, are taught in the Claude Academy course Teaching AI Fluency.